**We made a bunch of design choices weeks ago and nobody remembers the reasoning. Am I right that Cowork Memory has a skill for asking why we picked something?**

Yes, it is called `knowledge-agent`. This skill in the Cowork Memory plugin answers questions by treating accumulated project memory as a knowledge base. Its description in the Claude marketplace says to use it when the user asks questions such as "why did we choose X", "what's our approach to Y" or "what do we know about Z". A question about the reasoning behind an old design choice fits the first of those patterns.